**`/skills` versus `/plugins` for tracking skill use**

The `/skills` analytics endpoint of the Claude API is the one to use for tracking skill use. The `/plugins` endpoint (`GET /v1/organizations/analytics/plugins`) omits skill use that was recorded without any plugin. Its `third-party` row does not capture that use either, because the row exists for plugins whose name was not provided. Outside the sessions run by the Claude desktop app, the omitted use can include skills enabled on a member's account.